**Q: Inherited a repo that reads `input.action` from Claude's tool calls and sets `display_width_px`. What am I looking at?**

That is the earlier computer use tool for the Claude API, `computer_20251124`. It requires the beta `computer-use-2025-11-24` and is declared as an entry named `computer` with display dimensions (the values here are examples):

```json
{"type": "computer_20251124", "name": "computer", "display_width_px": 1280, "display_height_px": 800}
```

Each call puts the requested action in `input.action`, which explains your handler.

The tool keeps working, but only on models and platforms that offer it. Claude Opus 5 accepts it. Claude Opus 5.5 and Claude Sonnet 5.5 return a 400 on the Claude API and Google Cloud, though Amazon Bedrock still accepts it for them. The current form is the toolset `computer_toolset_20260801`, which can't share a request with the earlier tool.